Review comments are arriving on Ines's merge request, but Claude Code isn't reacting to them. Scrolling up, the data engineer finds a line beginning `Claude can't see checks or comments on`, followed by her host.

This tells her that Claude Code couldn't use the host's web API when the watch started. A watch is the follow-up work that Claude does on a pull request or merge request after `/ship`'s review or after `/steward`. To look for the reason, she types:

```
/ship terms
```

If that gives a cause, she fixes it and types `/steward` again, with any arguments she used before. A self-hosted GitLab or Bitbucket server may still need to be set up from a terminal. If her code were on a host of another kind, such as Gitea, she would have to watch checks and comments herself.